The `/build-dashboard` command in Anthropic's data plugin comes with three example requests, and each draws its data from a different place. The first builds a monthly sales dashboard from an orders table. The second turns pasted CSV support-ticket data into a dashboard. The third creates a template executive dashboard for a SaaS company using sample data, showing MRR (monthly recurring revenue), churn, new customers and NPS (Net Promoter Score).

```
/build-dashboard Monthly sales dashboard with revenue trend, top products, and regional breakdown. Data is in the orders table.
```

```
/build-dashboard Here's our support ticket data [pastes CSV]. Build a dashboard showing volume by priority, response time trends, and resolution rates.
```

```
/build-dashboard Create a template executive dashboard for a SaaS company showing MRR, churn, new customers, and NPS. Use sample data.
```